A QA engineer has rewritten her agent's instructions and wants quick feedback before committing several minutes to a full game. She is competing in Agent Battle, the Claude Managed Agents workshop in anthropics/cwc-workshops where the most Minecraft diamonds wins and fewest tokens breaks ties.

The workshop gives her two commands:

```bash
python3 my_agent.py --eval
python3 my_agent.py
```

The first, with `--eval`, produces a scorecard in roughly 30–60 seconds without starting a run, which suits her quick check. The second starts a real run. Every run lasts 5 minutes and posts to the leaderboard. Because the best run is the one that counts, the `/cwc-setup` command has Claude tell participants to iterate freely. She launches runs herself, as that command instructs Claude not to run `python3 my_agent.py` for a participant.